`Permission denied (publickey)` is one error that `git push` over SSH can produce in a Claude Desktop Code session when saved SSH and cloud logins are hidden from sandboxed commands. The message doesn't name the sandbox. In Claude Desktop 18.57950.2 and later, the logins are hidden when Claude Code's own settings turn on the sandbox or Claude Code managed settings tighten it. Where only Claude Desktop's own policy turns on the sandbox, sandboxed commands can still read these logins, unless `blockReadsOutsideWorkingDirectories` hides them.